Noor hardens Linux servers with a tight application allowlist and minimal images. She added the two preinstalled Claude programs to the list and wonders whether SSH users need permission to run anything else from the system folders.

They do. On every host where the remote server and Claude Code are preinstalled in `/usr/libexec/claude-desktop-ssh` for Claude Desktop SSH remote sessions, SSH users must be allowed to run:

* `/bin/sh`
* `stat`, from `/usr/bin` or `/bin`
* `readlink`, from `/usr/bin` or `/bin`

That `stat` must accept the `-c` option, as the one in GNU coreutils does. Noor can see whether it does by running this as an SSH user:

```bash
stat -c '%U:%G %a %n' /usr/libexec/claude-desktop-ssh
```

These hosts serve devices where `sshHostProgramsPreinstalled` is `true`, a key that requires Claude Desktop 6.6395.0 or later (6.6395.1 or later on a Mac).